A coding bootcamp instructor is asked by students how a developer's week changes once AI tools are in daily use. She would like a real company's breakdown to show them.

Doctolib, the European healthcare platform, offers one in Anthropic's Claude Code case study. By Doctolib's own estimates, writing code took 40 to 45% of an engineer's time before AI. About a year later it took roughly 20%, and the time spent on review and specifications had grown. These are internal estimates, and they amount to roughly halving the share of time spent writing code. Jean-Claude Kuo, Staff Product Manager at Doctolib, interpreted the change: "Overall, this shift illustrates how Claude is helping our teams move from execution-heavy workflows toward more thoughtful, review-driven, and cross-functional ways of working."